**Design note: should a research agent move to Claude Fable 5.2?**

*Proposal.* Replace Claude Fable 5.1 with the newer Claude Fable 5.2 in a search-and-fetch research agent on the Claude Messages API.

*Evidence.* Anthropic ran Fable 5.2 before its release on DeepResearch Bench II, a rubric-graded research benchmark. All figures below are for the 44 tasks that every setting answered and the judge fully graded.

The newer version saved money and lost quality at each effort level. Savings over Fable 5.1 were 61% (`low`), 54% (`medium`) and 20% (`high`); the score drops were 5.8, 7.0 and 4.7 points.

Raising effort recovers only part of the loss. Fable 5.2 went from 54.5% at `low` ($1.50 per task) to 55.0% at `medium` ($2.20), a 0.6-point difference with a 95% interval of -0.6 to 1.8. At `high` it reached 57.7% for $4.86, which is 3.3 points over `low` at 3.2 times the cost.

*Alternatives.* Claude Sonnet 5.5 at `high` cost $1.13 per task. Fable 5.2 at `high` cost 4.3 times that and was not measurably better (0.5 points, -1.2 to 2.2). Claude Opus 5.5 at `medium` cost $1.68, so Fable 5.2 at `high` was 2.9 times as expensive while trailing by 1.9 points (-3.6 to -0.2).

*Strength of the Opus 5.5 result.* Further runs kept the same tool behavior, cutting search queries over 120 characters. On 43 tasks, Fable 5.2 at `high` trailed by 0.9 points, with an interval from 1.0 above to 2.7 below, which includes zero.

*Decision.* Run Fable 5.2, Fable 5.1, Opus 5.5 and Sonnet 5.5 on the agent's own tasks before switching.